**Q: A colleague told me the ic-memo skill forces a yes-or-no verdict at the end of the memo. True?**

Not quite, since there are three options. In the ic-memo skill from Anthropic's anthropics/financial-services repository, the final Recommendation section of the investment committee memo gives a clear call of Proceed, Pass or Conditional proceed, together with key conditions or next steps.

Just before it, the 1-page Risk Factors section ranks key risks by severity and likelihood, pairs each with mitigants, and flags deal-breaker risks if there are any. The repository's README adds that such memos are drafts for review by a qualified professional, staged for human sign-off, and are not investment advice.